**Steps to give someone Claude Design Admin?**

On a Claude Enterprise plan, you grant it through a custom role:

1. Go to Organization settings > Roles and create or edit a custom role.
2. In the "Admin permissions" tab, find Claude Design Admin under Product admin and set it to "Can manage."
3. Assign the role to a group. Users in that group inherit the permission.
4. Set each user's role to "Custom."

The permission covers publishing a design system, setting the organization default, and deleting a design system in the standalone Claude Design app only. It gives no such rights over design systems created in Artifacts.